A trivia-night app's question checker was configured on the Claude API with two lines that switch off searching and fetching web pages. After the move to AWS, those harmless-looking lines remain, and the request that carries them is rejected.

Web search and web fetch are not available in Claude Managed Agents on Amazon Bedrock (beta). Naming either tool in the agent toolset's `configs` (`Configs` in C# and Go) returns a 400 error, and an entry that only turns the tool off counts as naming it. The developer deletes both entries from `configs` and sends the request again; the toolset has neither tool on Amazon Bedrock anyway.

An agent that does need search can get AWS's Web Search Tool, which is one of the MCP tools that Amazon Bedrock AgentCore Gateway provides.